**We have an internal web service that sets up git worktrees. Can Claude Code's `WorktreeCreate` hook call it over HTTP, and how does the service report where the worktree ended up?**

Claude Code 2.1.84, released March 26, 2026, added `type: "http"` support to the `WorktreeCreate` hook, so the hook can be defined with the HTTP type.

Your service reports the location in its response JSON. It returns the path of the created worktree in this field:

```
hookSpecificOutput.worktreePath
```

In other words, `worktreePath` sits inside `hookSpecificOutput` in the JSON that the service sends back. HTTP support for this hook was new in 2.1.84, so check `claude --version` on each machine that will use it.